**I bounce between the Claude Code terminal, VS Code, the desktop app, and claude.ai/code. Does installing a plugin once cover all of them?**

It covers three of the four on one computer, provided you install at user scope, which enables the plugin for you in every project on that machine. The terminal, the desktop app's local sessions, and the VS Code extension all read the same settings files, so a user-scope install in any one of them makes the plugin available in the other two.

Cloud sessions are the exception. A cloud session, including one in the browser at claude.ai/code, doesn't load the plugins in your local settings.